**Questions and answers: rows that need attention in the claude-for-manufacturing consolidated dataset**

The `data-consolidate` skill of the claude-for-manufacturing plugin emits the consolidated dataset, a workbook whose rows carry columns describing how each one joined. These answers follow contract version 6.

*A row says `proposed_normalization`. Is it joined?*
No. That status marks a row that matches only after someone approves a proposed fix, which applies to mismatch classes 2 to 5. Approval changes it to `normalized`, and until then it stays out of the join. The full `join_status` set is `matched`, `unmatched`, `normalized`, `duplicate` and `proposed_normalization`.

*Why is `mismatch_class` empty on some rows?*
It is null when the row is matched. Its values are integers from 1 to 8, defined in the `mismatch-classes.md` reference file of `data-consolidate`.

*When is `contradicted_by` filled?*
Only on class 6 rows. It identifies the source and record proving that the missing activity took place, as in `quality_ncrs.csv NCR-2026-0141`. On all other rows it is null.

*What appears in `integrity_flags`?*
The names of failed integrity checks from `join-keys.md` in `data-consolidate`: `sign_convention`, `mixed_sign`, `end_before_start`, `duration_mismatch`, `ncr_part_differs`, `ncr_dated_before_wo`, `future_timestamp` and `units_conflict`. A row without failures holds null.

*Normalization removed a part's revision. Is it lost?*
No. When rung 5 of the normalization ladder strips a revision, the nullable `part_revision` column preserves it.

*The maintenance tab has no `work_order` column. Is that an error?*
It is correct. The `maintenance_work_orders` tab requires `maintenance_wo`, and the contract says that column is never named `work_order`.